Near the end of a long setup session, an in-house attorney suspects that a question or two scrolled past without his answering. He worries that his settings will be saved with holes he never noticed. The employment-legal plugin in anthropics/claude-for-legal guards against this in its `cold-start-interview` skill.

Before writing the configuration, Claude is told to review the interview, list every question that was skipped or answered with a placeholder, ask whether to fill them now or leave them as placeholders, and wait for the answer. The skill says never to write a configuration with silent gaps, so each placeholder reflects a deliberate choice by the user. It also restricts the LIMITED DATA flag, which applies only to documents the user chose to skip and not to questions the interview skipped on them.